The build for a recipe-catalog tool fails in TypeScript. A developer added a setting so that the tool's agent can clean up hundreds of recipes in parallel, and the compiler rejects it. His first idea is to cast the object so the error goes away.

The setting is the `multiagent_20261001` block, which enables dynamic workflows in Claude Managed Agents (beta): runs of many agents that follow a workflow the agent writes. His SDK release predates the types for that block and for the `workflow_run.*` events. Casting either one, or silencing the type checker, is the wrong fix.

He should upgrade to the SDK release that adds dynamic workflows, which includes `BetaManagedAgentsMultiagent20261001Params`. (In Python, the types need 1.13.0 or later.) If he chooses not to upgrade, or no release has the types yet, he builds the request with cURL or `ant` and leaves a note to upgrade.